A plugin entry's `headersHelper` is a command that prints the HTTP headers for that plugin's archive download in Claude Code. Users see the command and the archive URL every time they install or update that single plugin in one of three places, and it runs only after they accept. The places are the plugin's own view in `/plugin` in a terminal session, the shell commands `claude plugin install` and `claude plugin update`, and the **Manage plugins** dialog in the VS Code extension, version 2.1.290 or later.